Whenever a podcast-ad copywriting agent drifts toward the wrong sponsor, the producer's only fix is to abandon the job and launch a fresh one. The developer wants a stop button and a "do this instead" box.

Claude Managed Agents (beta, header `managed-agents-2026-04-01`) provides both through the session event stream, which is used to send events, stream responses, and interrupt or redirect a session while it runs.

For a session working on an outcome, meaning a target that a grader checks against a rubric, the box sends a `user.message` event to steer the work in progress. The button sends `user.interrupt`, which pauses the current outcome and sets the `result` of the `span.outcome_evaluation_end` event to `interrupted`. The producer can then start a new outcome. A session supports only one outcome at a time.